An unrecognized status on a Claude API user profile should be handled the same way as `restricted`. The recognized values depend on which enforcement actions, meaning restrictions or bans from Anthropic, are open. A profile with nothing open is `unrestricted`, one with an open ban is `banned`, and one with an open action of another kind is `restricted`. The profile field that carries this summary is `enforcement_status`.